**Can I cap how much a single team's Workspace spends per month in the Claude Console?**

You can. Go to the Workspaces page at platform.claude.com/settings/workspaces and select the Workspace. In the panel that opens, click "Spend limits", then choose "Change limit" under Monthly limit and set the amount.

Three rules apply:

- The Workspace's spend limit has to be lower than your organization's limit.
- When you leave it unset, the Workspace defaults to the organization's limit.
- The default Workspace cannot be given a spend limit at all.